Marisol writes the documentation for a small software company. She keeps a long set of instructions for Claude in a text file and does not want to paste them into her workflow every time they change.

The Claude Code Base Action, which runs Claude Code inside GitHub Actions workflows, accepts its prompt in two forms. The `prompt` input holds the text itself, and the `prompt_file` input holds a path to a file that contains it. Marisol uses the second:

```yaml
- name: Run Claude Code with prompt file
  uses: anthropics/claude-code-base-action@beta
  with:
    prompt_file: "/path/to/prompt.txt"
    anthropic_api_key: ${{ secrets.ANTHROPIC_API_KEY }}
```

Each input is optional taken alone, but exactly one of them has to be present. A step must provide either `prompt` or `prompt_file`, and it must not provide both.